A finance controller reviewing outgoing quotes sees that a customer never mentioned how parts should be packed, and that one drawing has no revision letter. He asks how those silences are handled in the price.

The intake form contract of the claude-for-manufacturing plugin gives the `quote-build` skill a rule for each. The commercial terms are `payment`, `freight`, `packaging` and `liability`. When one is null, `quote-build` quotes against the plant's standard for that term, names the assumption on the exclusions list and keeps the row in the missing register, which lists what was never stated. When `revision` is null on a line that has a drawing, it quotes only with the revision named as unknown in the assumptions, again keeping the missing-register row. In the contract's example, `packaging: null` has such a row.